An HTTP 400 status on a request to delete an RBAC Group through the Claude API does not by itself identify the error, because two of the endpoint's own codes share that status. A Claude Enterprise organization calling the beta Delete RBAC Group endpoint tells them apart by reading `error.details.error_code` in the response body. The two listed values for status 400 are `rbac_group_grants_owner_access` and `rbac_group_owner_access_unconfirmed`. General HTTP errors remain possible as well.